**Q: Which Claude Code comes with the January 2027 Claude Desktop release? I need it for our software inventory.**

Claude Desktop v20.24353.0, released on 2027-01-05, bundled Claude Code version 2.1.359. Your inventory should record the two numbers separately, because they describe different things: 20.24353.0 is the version of the desktop app, and 2.1.359 is the version of Claude Code that shipped with it.

The number 2.1.359 also matters if your team runs Code sessions on SSH hosts. That same release changed the Claude Code version those hosts need to 2.1.359, so the bundled version and the required SSH host version matched for that release.